**Adding a line of detail after an action**

An action such as `left_click` may hand back one line of text or nothing at all. Claude sees a short confirmation, for example `Clicked.`, and any returned line follows in a separate text block. In the browser toolset (beta in the Python and TypeScript SDKs), this covers every driver member apart from screenshots, `navigate`, tab operations and the string members. String members pass their text to Claude as is, and an empty string shows up as `(empty)`. They are `read_page`, `get_page_text`, `find`, `read_console`, `read_network` and `javascript_exec`.